The approval question is the last thing on the run sheet, the payroll summary defined by the payroll-prep skill in Anthropic's Small Business plugin. It is stated as a total and a date. The skill's sample wording reads: "5 people, 230 hours, USD 10,652 out on March 20, with 2 flags still open. Stage it?" That one line gives the owner the number of people, the hours, the cash going out, the pay date and the open flags.